**Turn order when returning a tool result to Claude? And which turns are strings versus arrays?**

Anthropic's cURL tool-use example for the Claude Messages API sends three turns in the follow-up request: user, assistant, user.

```json
"messages": [
  {"role": "user", "content": "What is the weather in Paris?"},
  {"role": "assistant", "content": [
    {"type": "text", "text": "Let me check the weather."},
    {"type": "tool_use", "id": "toolu_abc123", "name": "get_weather", "input": {"location": "Paris"}}
  ]},
  {"role": "user", "content": [
    {"type": "tool_result", "tool_use_id": "toolu_abc123", "content": "72°F and sunny"}
  ]}
]
```

The opening question is a plain string. Claude's turn is a content array, with a `text` block first and then the `tool_use` block that requests the call. The closing user turn is also an array, holding the `tool_result` block with the tool's output.